**Q: Is `clear_at` the only route to regular status updates from a Claude agent? Trying to work out whether I'm stuck without it.**

**A:** You have another option. `clear_at` belongs to turn-scoped system messages, a beta feature (`mid-conversation-system-clear-at-2026-08-21`) that lets your loop drop in an instruction lasting until the next user message, for example a reminder after several silent tool calls. Where those messages aren't available, put the request in the system prompt and ask Claude there to give the user regular updates during long turns. That makes it a standing instruction, whereas the turn-scoped reminder is sent only once the agent has been quiet for a while. Anthropic's guidance on keeping users informed during long turns supplies a system prompt line for Claude Fable 5.2.